**Diagnosing a self-hosted session that didn't start**

If a session in a Claude Code self-hosted environment (public beta on Team and Enterprise plans) never starts and you suspect the fetch of server-managed settings, look at what Claude Code printed last. That output is available in two places: the session itself and the log of the runner, the process that executes sessions on your infrastructure. A failed settings fetch is confirmed as the cause when the output includes this line:

```text
Your organization requires remote managed settings to load, but they could not be loaded.
```